**`anthropic.request.id` and the other correlation attributes**

`anthropic.request.id` on an Anthropic Python SDK OpenTelemetry span holds the value of the `request-id` response header, such as `req_011Cg1MqD5J9qv8hW8Nr9hJ6`. It has two uses: quote it to support, and join on it to pair the SDK's `CLIENT` span with the `SERVER` span that the Claude API emits for the same request. API spans exist on the Claude API only and arrive through a destination registered in the Console. Two more correlation attributes, `anthropic.organization.id` and `anthropic.workspace.id`, let you split traffic per workspace in a shared backend. Both SDK and API spans are in beta.